**Container reuse across both Skill types**

Container reuse, meaning that a Claude Messages API request names an existing container by its ID, applies to Anthropic's pre-built Agent Skills and to custom ones that a developer has uploaded. Only the Skill entry changes between them. The first Python fragment continues a custom Skill after a `pause_turn` stop reason, and the second continues a multi-turn conversation with Anthropic's `xlsx` Skill.

```python
container={
    "id": response.container.id,
    "skills": [{"type": "custom", "skill_id": "skill_01AbCdEfGhIjKlMnOpQrStUv", "version": "latest"}],
}

container={
    "id": response1.container.id,
    "skills": [{"type": "anthropic", "skill_id": "xlsx", "version": "latest"}],
}
```